A vendor of library cataloging software deploys its assistant wherever each university already buys cloud services. The product lead would like librarians to see a live line describing Claude's current step, and fears maintaining a separate compatibility matrix for every cloud.

Most of that matrix collapses into a single row. Thinking titles, short status lines streamed while Claude thinks, have one shared availability entry (Messages API, beta, "All models") for six platforms:

* Claude API
* Amazon Bedrock
* Claude Platform on AWS
* Claude Models on Google Cloud (Anthropic managed)
* Claude Models on Google Cloud (Google managed)
* Microsoft Foundry

On each, the request streams, sets `thinking.display` to `"titles"`, and sends the `thinking-display-titles-2026-12-01` beta header. Amazon Bedrock's `bedrock-runtime` endpoint needs its own row: it has a named model list, and Claude 4.6 and earlier models there might reject the header with a 400 error.